A managing director at an investment bank needs slides to pitch a CEO and wonders how long her team should expect them to take. Hebbia described how that timeline has moved. Before AI, a junior banker spent 2-3 days learning the company, pulling financials and building slides. In the pre-Opus days, the time to a first draft compressed by 12 to 24 hours. With earlier Opus models on Hebbia, founding product manager Divya Mehta said, the job took about a day end to end. Hebbia then codified it in its Matrix product as deterministic agentic steps that gather data across sources, do the analysis, and build the final deck, financial model and internal research in a couple of minutes. In July 2026 Mehta said Claude Fable 5 tightens it further.